**Design note: what goes into a launch design skill in Claude**

A skill is a repeatable process written down as steps for Claude. The example skill `launch-design-process` comes out of a finished launch design: in the chat where that design was made, the marketer asks Claude to create a skill from the process, then saves it once Claude is done.

The skill has five steps.

1. **Lay out the requested artboards to the brand guidelines.** Artboards are the individual pieces on a design's canvas, such as a LinkedIn square or a one-pager for sales.
2. **Use the approved quotes, numbers, and product lines word for word.**
3. **Cite where each one came from.** A reviewer can then trace each claim to its file.
4. **Apply the corrections from the first launch design.** The request to build the skill tells Claude to apply the corrections given in that chat, so the follow-up edits become part of the process.
5. **List any wording that is Claude's own.** Those words need to be approved or replaced.

The steps matter beyond the author because a skill packages a process for other people. Teammates such as channel leads can run it on their own launch work and get results in the same format. A shared skill is view-only, so they run the five steps as the author wrote them. Sharing is available on Team and Enterprise plans, unless skill sharing is off for the organization.